Oluwaseun wrote logic to wave through edits in a scratch folder, yet while Claude Code is in plan mode those edits aren't approved.

His logic lives in a Claude Code mod's `tool.check` hook, the function that runs when Claude Code decides whether a tool call may run. The hook decides a call itself by returning its own object, such as `{ decision: 'allow' }` or `{ decision: 'deny', reason }`, and it can also return `ask`. To leave the decision alone, it returns what `await next(e)` gives it, which is Claude Code's own decision.

Plan mode explains his symptom. There, for a call that isn't read-only, such as a file edit, the hook can tighten the decision `next(e)` returns but can't loosen it. Separately, some permission rules and `PreToolUse` hook decisions can't be replaced by a hook's `allow`.